**What do I do with traffic that Linked billing can't charge to the customer? Drop it?**

You can still serve it by sending those Claude API requests as ones you pay for. Linked billing, in beta under Claude Platform OAuth, can't bill a customer in two situations. The first is when the customer's organization can't be billed this way, such as one billed through a cloud marketplace. The second is when the endpoint can't bill a customer, such as Message Batches or Claude Managed Agents. To pay yourself, leave out `billing_policy` or set its `bill_to` to `self`. Note that an organization Anthropic has limited to billing customers can't pay for requests itself.